A farming co-op's advisory app should look up pest alerts online, read an extension-office page that a grower links, and run a fertilizer calculation in code. Its only developer dreads maintaining a search client, a page downloader and an isolated place to run scripts.

All three needs are use cases for server-executed tools on Claude Platform: `web_search` for searching, `web_fetch` for retrieving a page and `code_execution` for the code sandbox. Anthropic runs these operations, so the developer reads results instead of producing them.

The app enables the tools in its Claude API request and never constructs a `tool_result` block for them. The response includes `server_tool_use` blocks that show what ran and what came back, and execution is commonly complete by then. The main exceptions are a paused loop (`stop_reason: "pause_turn"`) and a turn in which Claude also calls a client tool that the app executes.